**Utility scripts in the hook-development skill**

The hook-development skill, one of seven skills in Anthropic's plugin-dev plugin for Claude Code, covers hooks (event-driven automation) and includes three utility scripts. `validate-hook-schema.sh` validates the structure of a hooks.json file. `test-hook.sh` tests a hook with sample input before deployment. `hook-linter.sh` lints a hook script for best practices.

```bash
# Validate hooks.json structure
./validate-hook-schema.sh hooks/hooks.json

# Test hooks before deployment
./test-hook.sh my-hook.sh test-input.json

# Lint hook scripts for best practices
./hook-linter.sh my-hook.sh
```